**Signing steps that break the Zoom Windows Meeting SDK**

A build or deployment process that re-signs the Zoom Windows Meeting SDK's protected files, or adds a new signature to them, makes the SDK report an error at run time. Leaving those files out of the signing step is the solution given in the Zoom plugin's Windows troubleshooting guide for v6.7.2.26830. For a case where nothing was re-signed and the problem remains, the same guide points to the Zoom Developer Forum (devforum.zoom.us). The code for this file signing error is `105035`.